**Is Enterprise Frontier Safeguards for customer traffic generally available on every Claude model?**

It's in beta, and on select models only. Enterprise Frontier Safeguards (EFS) keeps customers' safety data in a bucket that you or they hold. Messages API support varies by platform:

- Claude API and Claude Models on Google Cloud (Anthropic managed): Claude Fable 5.2, 5.1 and 5; Claude Opus 5.6, 5.5, 5, 4.8, 4.7, 4.6 and 4.5; Claude Sonnet 5.6, 5.5, 5 and 4.6; Claude Haiku 5.5 and 4.5.
- Amazon Bedrock (bedrock-runtime) and Claude Models on Google Cloud (Google managed): Claude Fable 5.2, 5.1 and 5.
- Claude Platform on AWS: all models.

All of these carry beta status.